Building a Claude Code plugin seed, a plugins directory prepared for a container image or CI runner, means sending installs to the seed path instead of `~/.claude/plugins`. The finished directory holds `known_marketplaces.json`, `marketplaces/<name>/` and `cache/<marketplace>/<plugin>/<version>/`, just as the default directory does, and its mount path needn't match its build path. Add the marketplace first and install the plugin second, prefixing each command with `CLAUDE_CODE_PLUGIN_CACHE_DIR`:

```bash
CLAUDE_CODE_PLUGIN_CACHE_DIR=/opt/claude-seed claude plugin marketplace add your-org/your-marketplace
CLAUDE_CODE_PLUGIN_CACHE_DIR=/opt/claude-seed claude plugin install code-formatter@your-marketplace
```